**Q: Our writers all sound different and nobody has ever written down how the company should sound. Is there something in Cowork that can work it out from what we've already published?**

The Brand voice plugin is built for that. It was made by Tribe AI and was among the pre-built plugin templates Anthropic added to Cowork on February 24, 2026. The plugin analyzes three kinds of input: a company's existing documents, its marketing materials, and its conversations. From those it distills the brand's voice into what Anthropic calls "clear, enforceable guidelines." In Cowork, a plugin turns Claude into a specialized agent for a particular role or department.